Before committing a sprint to it, the lead developer at a film festival wants to see whether Claude can handle the desktop software that holds the screening schedule. She needs something that already works, kept apart from her own machine, and she wants to look at the screen while it runs.

Anthropic's computer use reference implementation fits. It lives in the `computer-use-demo` directory of the `anthropics/claude-quickstarts` repository on GitHub, and it is a complete working example of the computer use tool, which gives Claude screenshot, mouse and keyboard control of a desktop.

For security and isolation, the whole environment runs inside a Docker container: the virtual display, the desktop, the applications, the tool code and the agent loop. Port mappings on the container let her view the environment and interact with it while Claude works.